Tomás works on a transcription service and is feeding it sound from live meetings. His speech pipeline asks how many samples per second it is getting, whether the sound is mono or stereo, and how many bytes to read.

The Zoom Meeting SDK for Windows supplies these through `AudioRawData`, which has four methods in the Windows reference of the Zoom plugin (Anthropic's knowledge-work-plugins repository). `GetBuffer()` returns the audio buffer as a `char*`. The other three return `uint32_t`: `GetBufferLen()` is the buffer length in bytes, `GetSampleRate()` is the sample rate in Hz, and `GetChannelNum()` is the number of channels.

The reference describes the audio as 16-bit little-endian PCM, typically at 32000 Hz, in mono or stereo. Because that rate is only typical, Tomás reads the real values with `data->GetSampleRate()` and `data->GetChannelNum()` and passes them on.